# Design note: sizing Claude Code workflow runs on a Linux machine

**Goal.** Run Claude Code workflows that fan out to many agents while keeping memory use visible.

**Starting point.** With nothing configured, one workflow run executes up to 16 agents at once, and fewer when Claude Code has fewer CPUs available. Extra `agent()` calls are queued until a slot frees up.

**Decision 1: allow 32 agents.** `CLAUDE_CODE_WORKFLOW_MAX_CONCURRENT_AGENTS` accepts `1` to `256` and needs v2.1.269 or later. An out-of-range number, or anything other than plain digits, leaves the default in place. The cost is memory: the transcript of every running agent stays in Claude Code's memory, so a higher number uses more.

**Decision 2: warn Claude about low memory.** On Linux and WSL, `CLAUDE_CODE_WARN_MEMORY_FREE_GIB` (v2.1.304 or later) takes a whole number of GiB. When available memory drops below it, Claude receives a system reminder that says how much is available. Unset, `0`, or a value that is not plain digits means no reminder. We export it in the launch script because Claude Code ignores a copy delivered through a settings `env` block.

**Decision 3: keep the prefix stagger.** When several agents in a fan-out share a prompt-cache prefix, Claude Code holds all but the first until the first response begins. The others then read the cached prefix instead of each processing it uncached. `CLAUDE_CODE_WORKFLOW_PREFIX_STAGGER_MS` (v2.1.229 or later) caps the hold in milliseconds, and we leave it at the default of `5000`. A value of `0` would disable the wait, and agents never wait when `DISABLE_PROMPT_CACHING` is set.

```bash
export CLAUDE_CODE_WORKFLOW_MAX_CONCURRENT_AGENTS="32"
export CLAUDE_CODE_WARN_MEMORY_FREE_GIB="4"
claude
```